Generating a typed client for an airline caterer's internal platform, an engineer needs to decide how many modules the "people in Claude" package should have and which base path each one uses.

For a Claude Enterprise (claude.ai) organization, user management in the Admin API has five resources, so five modules fit. Every path sits under `https://api.anthropic.com/v1/organizations/`:

| Module | Path | Purpose |
| --- | --- | --- |
| Members | `users` | List, look up, change roles, remove, sign out (beta) |
| Invites | `invites` | Send, track, withdraw |
| Groups | `rbac_groups` | Read, create, rename, delete |
| Group members | `rbac_groups/{rbac_group_id}/members` | Read, add, remove |
| Custom roles | `rbac_roles` | Read roles and their permissions |

The custom roles module needs no write methods, because the API only reads those roles. Each request is authenticated with an Enterprise Admin API key that holds the matching scope.